The cookbook-audit style guide in anthropics/claude-cookbooks leaves authors several options for the core sections of a notebook. They may include an architecture overview, show an entire project, or build toward a larger one. Visuals are welcome as a way to break up long content, and the guide states a preference about them: "Prefer inline images over linking to external content."